Elena runs a tutoring platform and wants each agent session to load skills from an S3 folder named after that session. Defining a separate agent per session seemed to be the only way.

One agent is enough with Claude Managed Agents on Amazon Bedrock (beta). In an `s3_mount` skill entry, which mounts an S3 folder of skills into the sandbox, a folder name in `s3_uri` can be the template variable `{session_id}`. She sends those characters as written, and the service replaces them with each session's own ID when that session is created.

```json
"s3_uri": "s3://tutoring-assets/skills/{session_id}/"
```

The value has the form `s3://bucket/folder/` with one or more folder names, and holds up to 1024 characters with any `{session_id}` filled in. It must name a general purpose bucket by the bucket's name, not by an access point alias.